`sh -s 2.24.0` at the end of the curl install command selects a specific version of the `ant` CLI, the Claude API's terminal tool. The number after `-s` is the version to install, and 2.24.0 is an example value.

```bash
curl -fsSL https://platform.claude.com/install/ant.sh | sh -s 2.24.0
```

Versions come from the GitHub releases page at github.com/anthropics/anthropic-cli/releases.